Fourteen tools spread over six categories make up one Android plugin in the Claude marketplace. According to that plugin's listing, together they amount to complete automation of Android development. The tool count and the claim both belong to Replicant MCP, an MCP server built for AI-assisted Android development with Claude.